Customers send data terms to the software company where Ingrid is counsel. She wants to gather her answers before a setup interview and asks which topics to prepare.

Her company acts as a processor, handling customers' data for the customers' purposes. For that role, the cold-start interview of the privacy-legal plugin (Anthropic's claude-for-legal repository) asks about six positions on a DPA, or data processing agreement:

- whether the company pushes its own standard DPA or takes customer paper
- audit rights: a SOC 2 report, or on-site audits
- the shortest breach notification window it has agreed to
- subprocessor approval: notification only, or a customer veto
- data location commitments, such as committing to a region
- deletion on termination: how many days, and whether it is certified

Her answers feed `/dpa-review`, which redlines inbound DPAs against them.